**I'm writing the parser for Claude's bash tool calls. What does the response look like, and which piece do I hand to my shell?**

Hand `input.command` to your shell. When Claude calls the bash tool (`bash_20250124`) on the Claude API, the response carries `stop_reason: "tool_use"`, and its `content` includes a `tool_use` block with an `id`, the name `bash` and an `input`. A block from `claude-opus-5-6` asked to list Python files looks like this:

```json
{
  "type": "tool_use",
  "id": "toolu_01A09q90qw90lq917835lq9",
  "name": "bash",
  "input": {
    "command": "ls *.py"
  }
}
```

A `text` block can sit beside it in `content`, so pick blocks by their `type`. Your application runs `input.command` in its own bash session and sends the output back to Claude as a `tool_result`.